**Checking TRES wallet balances against DeBank**

A user who wants to audit, cross-check, verify or validate TRES balances can get a discrepancy report through Claude Code. DeBank is the point of comparison: wallet balances in TRES Finance are checked against it, and the report is generated from that check. The TRES Finance Plugin provides this through the skill called `tres-asset-balance-validation`.